The code `workspace_human_review_disabled` usually comes back, in a 400 error, when a request creates a Claude Managed Agents session or sends one a message in a workspace that can't run sessions because Anthropic Human Review is off. That review is Anthropic's examination of automated safety findings. Not every workspace returns the error: in some, the request succeeds and the session fails when it runs.